**Q: I'm new to donor-advised funds and looking at the Daffy MCP plugin for Claude. I assume the tax deduction comes when the money actually reaches a charity. Is that how Daffy works?**

No. According to Daffy's listing in the Claude marketplace, the deduction comes when you contribute to the fund, and giving to a charity is a separate step. The listing describes Daffy as a donor-advised fund, meaning one account for all of your giving. Members add cash, stock or crypto, get their tax deduction at the time of contribution, and invest the fund to grow tax-free. They can then give to any of 1.5 million+ US charities whenever they are ready.